Claude Code can draw its terminal interface in two ways: a classic renderer on the main screen, or a flicker-free renderer on the alternate screen that has virtualized scrollback. Left alone, Claude Code makes the choice itself. To state your choice, run `/tui default` for the classic one or `/tui fullscreen` for the alt-screen one. Either command saves the value in the `tui` key, which you can also write by hand in a user, project, local or managed settings file.

```json
{
  "tui": "default"
}
```